**Q: I just added the Windsor.ai for Social Ads plugin to Claude and haven't hooked up any ad accounts. Where do I begin?**

Start with the `social-ads-get-started` skill. Its job is to set up Windsor.ai for Social Ads and get you to a first answer. That includes signing in to the Windsor.ai social ads MCP (Model Context Protocol) server and connecting your ad accounts, which can be Meta Ads, TikTok Ads, LinkedIn Ads, Pinterest Ads or Snapchat Ads accounts. The same skill also handles reconnecting accounts, so it is useful after the first setup if one of them needs to be linked again.